**Q: Our services run in a VPC. How do we connect them to Claude Platform on AWS over PrivateLink, and which region do we pick?**

Create an interface VPC endpoint, and put it in the AWS region of your Claude Platform on AWS workspace. The endpoint service name to supply has this format:

```text
com.amazonaws.{region}.aws-external-anthropic
```

For a workspace in `us-east-2`, that becomes:

```text
com.amazonaws.us-east-2.aws-external-anthropic
```

AWS describes the creation procedure in its PrivateLink guide, "Access an AWS service using an interface VPC endpoint". Don't confuse this service name with the hostname in the base URL, `aws-external-anthropic.{region}.api.aws`, which is a separate string.